**Q: I'm moving the Claude Cookbook's multi-document agents notebook into a plain Python script. I assumed the `nest_asyncio` lines are required for LlamaIndex to talk to Claude. Do I keep them?**

They aren't a requirement for calling Claude. The "Multi-document agents" recipe (published March 2, 2024) marks them as necessary only in a Jupyter notebook:

```python
import nest_asyncio
nest_asyncio.apply()
```

The reason lies in Jupyter, which already runs an event loop behind the scenes. When the code starts another event loop to make async queries, the result is nested event loops, and those are normally not allowed. The recipe uses `nest_asyncio` to permit the nesting for convenience. Keep the two lines while you work in Jupyter; your standalone script doesn't need them.